**Q: Can't I just write one ideal summary per document and check whether Claude's output matches it? Seems simple enough.**

It is harder than that, and the Claude Cookbook's guide "Summarization with Claude" warns about it directly. There are many ways to summarize a document, and different summaries may be equally valid, so a summary that differs from yours is not necessarily worse. Which aspects matter also depends on the use case: the "best" summary can shift with the target audience and the level of detail wanted.

The guide adds that traditional metrics such as ROUGE scores are useful but limited in capturing coherence, factual accuracy and relevance. It therefore combines automated metrics, regular expressions and task-specific criteria, and notes that the most effective approach is often a combination tailored to the particular summarization task.